**Q: We're porting a long-running agent to Claude Opus 4.6. What in our request code should I check before switching?**

Check two things: thinking configuration and prefill. Anthropic launched Claude Opus 4.6 on February 5, 2026 for complex agentic tasks and long-horizon work, and recommended adaptive thinking for it:

```
thinking: {type: "adaptive"}
```

Manual thinking, meaning `type: "enabled"` together with `budget_tokens`, was deprecated for Claude Opus 4.6, so replace that configuration wherever your agent uses it.

Second, Claude Opus 4.6 does not support prefilling assistant messages, the technique of writing the start of the assistant's reply yourself so the model continues it. Any code path that depends on prefill needs a different approach on this model.